A mid-conversation `role: "system"` message, meaning an operator instruction inside `messages[]` in the Claude API, has a pitfall on Claude Sonnet 5.6. Placed right after a question that asks only for a calculation's result, such as one saying "Number only", it can make the model skip thinking and get the answer wrong. In that case, put the instruction text in the user message, before the question.